Although the client controls model selection, a Model Context Protocol (MCP) server requesting a generation can hint at a model by name and give numeric priorities for cost, intelligence and speed:

```json
{"hints": [{"name": "claude-3-sonnet"}], "costPriority": 0.3, "intelligencePriority": 0.8, "speedPriority": 0.5}
```

Here `hints` names `claude-3-sonnet`, and the three numbers are example values. The object shown is `modelPreferences`, sent in the `params` of a `sampling/createMessage` request. It is part of Sampling, which protocol version `2026-07-28` deprecated.